**Writing a typed HTTP wrapper for Get Deployment Run (Claude API, Managed Agents). Which headers does it define, and what types?**

Three headers are listed for the beta endpoint `GET /v1/deployment_runs/{deployment_run_id}`, and all three are marked optional:

- `anthropic-version` is a string.
- `anthropic-beta` is an array of AnthropicBeta values.
- `anthropic-workspace-id` is a string.

In your wrapper, model the beta header as a list and the other two as plain strings. Although they are optional in the schema, Anthropic's example requests send `anthropic-version: 2026-10-21` and `anthropic-beta: managed-agents-2026-04-01` on every platform shown. The `anthropic-workspace-id` header appears in the example for Claude Platform on AWS. Credentials travel separately from these three, for instance as `Authorization: Bearer $ANTHROPIC_API_KEY` on `api.anthropic.com`.